**Tracking API key creation and file downloads on Claude Platform**

A Claude Platform customer can follow events such as the creation of an API key, changes to members, workspaces or account settings, file creation, downloads and changes to skills. These appear as admin and system events or as resource events in the activity feed of the Claude Compliance API. A team hoping to read prompts or model responses this way will not find them, because the API does not offer conversation content for Claude Platform.